**Why is everything processed twice after catching up?**

*Rust SDK. After a dropped Claude Managed Agents stream I read `events.list(&session.id).auto_pager()`, expecting just the events I missed. Old agent messages got printed again.*

That call reads the session's event history, which isn't limited to the gap. It also contains the events that your client processed before the drop, and skipping them is your client's responsibility.

Keep a record of the ID of each event as you handle it, for example in a `std::collections::HashSet`, and make sure that the record outlives any single stream. On reconnect, reopen the stream with `events.stream(&session.id)`, read the history, and pass over every ID in the record. Here `events` is `client.beta().sessions().events()`, part of the beta Managed Agents methods.